An administrator at a logistics company gets a question from an engineer who cannot find the company-wide spending cap on her usage screen. On Team and Enterprise plans, the usage-credits row in Claude Code `/usage` is personal. It shows the engineer's own spend for the current month, set against any organization-defined limit that applies to her.

A limit covering the entire organization never appears in that row, which is why she cannot see the cap. If she has no limit of her own, the row lists her spend with nothing beside it. A colleague who sees no usage-credits row at all has usage credits turned off for him, since `/usage` omits the row while they are off for that user.